An engineering manager has a candidate interview on his calendar tomorrow and has done no preparation. He wants to know the background for the meeting, which questions to ask, and what the role's posting says.

BrightHire, a plugin listed in the Claude marketplace, describes itself as covering each of these. According to its listing, it retrieves and analyzes hiring data that includes scheduled interview context and prep materials, which is the background he lacks. The listing also names structured interview guides with questions and competencies, along with job descriptions for open positions. Once the conversation is over, another category from the listing becomes relevant to him: AI-generated notes and post-interview summaries. He can add BrightHire through the "Add to Claude" link at claude.com/marketplace/plugins/brighthire.